At a software startup, the marketing lead has to tell the founders which landing pages receive visitors sent by AI assistants, how the site does on Bing, and where its keywords rank. The Windsor.ai for Organic Traffic plugin for Claude covers all three, according to its Claude marketplace listing. From Google Analytics 4 (GA4), it reports sessions, engagement and key events from organic search and AI assistants, by landing page. Bing search performance comes from Bing Webmaster Tools. Keyword rankings and backlinks, meaning links from other sites, come from SEO tools that include Semrush, Ahrefs and SE Ranking. Since each of these is reported from Claude through Windsor.ai, she can put all three questions to Claude after adding the plugin.